**I'm new to this plugin. Once Claude has triaged the demand letter and given me its recommendation, what happens next?**

That depends on what you choose. The `/demand-received` skill in the claude-for-legal litigation-legal plugin lists four handoffs. If you decide to create a matter, Claude passes the work to the `matter-intake` skill with fields pre-populated. If you want to respond with a counter-demand, it goes to `demand-intake`, also pre-populated. Linking the letter to an existing matter means updating `related_matters` in the matter log. A demand that you leave standalone needs no further action. The skill supplies a recommendation, but the handoff follows the user's choice.